`/regulatory-legal:policy-redraft` is a skill in the regulatory-legal plugin from Anthropic's claude-for-legal repository. It produces a proposed marked-up policy redraft that closes a gap, a gap being what the plugin surfaces when it diffs a new regulation against the policy library. The result is a first draft for internal review, and it is not a direct edit to source documents.